**Email reply to procurement: what the Claude Sonnet 5.5 benchmark costs rest on**

Hi Dana,

You asked where the Claude Sonnet 5.5 numbers in our vendor summary come from. They are taken from Anthropic's "Optimizing for cost and intelligence" guide for Claude Platform, and here are answers to your four points.

*Who ran the tests?* Anthropic did. Results on benchmarks such as WideSearch, GDPval and SWE-bench Pro are internal Anthropic runs unless an individual reference states otherwise.

*Which build was tested?* The Claude Sonnet 5.5 results dated September 24, 2026, came from a pre-release build of the model. A fallback model answered none of the attempts in those runs.

*Is the newer Sonnet priced differently from Claude Sonnet 5 in these figures?* For input and output tokens it is not. The Claude Sonnet 5 figures and the September 24 Claude Sonnet 5.5 figures both use $2 USD per million input tokens and $10 USD per million output tokens.

*Why did you see two cache prices?* A cache read is input that is served from the prompt cache. Claude Sonnet 5.5 launched with a cache-read price of $0.20 USD per million tokens, and the current price is $0.10 USD. Anthropic took the token counts recorded in each September 24 run and priced the cache reads at $0.10 USD. If your spreadsheet still has $0.20 USD, its cache-read line will come out twice as large for the same tokens. Please don't copy either figure to other rows, since the cache-read price differs by model.

Best,
Rafael